The math-olympiad skill's `verifier_patterns.md`, part of Anthropic's claude-plugins-official repository, gives its proof verifier two standing instructions about when to run particular checks. Pattern 18 (tautological reduction) and Pattern 19 (derived obstruction vs base obstruction) are to be run after any positive finding. Pattern 40, named "One-line-proof-too-clean", is to be run on any proof that feels too short.